**Q: Tried to delete an old tier we made in Claude for government. Refused. Why?**

Something still points at it. Deleting a self-managed seat tier (one your organization created) is refused in two cases: when any users are still assigned to the tier, or when any group mapping on the **Group mappings** page points at it.

Clear those references first by reassigning the users and by reassigning or removing the mappings. Then go to **People > Tiers** in the organization admin portal, open the tier, and click **Delete**. Be sure before you do, because deletion removes the tier entirely and is permanent.